Editing `settings.json` became the favored way to configure Claude Code once the `claude config` commands were deprecated. In that release the `allowedTools` and `ignorePatterns` entries moved out of `.claude.json` and into `settings.json`, and anyone used to typing `/allowed-tools` found the command under a new name, `/permissions`. All three changes belong to version 1.0.7.